A technical writer is preparing two sample programs for the Anthropic SDK for Rust, one for the Claude API and one for Bedrock. She needs to decide how each should name its model.

The Claude SDKs' shared rules in the CLAUDE.md of anthropics/anthropic-sdk-rust settle both cases. Examples use a current model ID, or the generated constant for one. Bedrock examples use an inference-profile model ID, which has a `global.` prefix or a regional one such as `us.`.

For the first program she picks the generated constant of a current model. For the Bedrock program she writes an ID that starts with `global.` or `us.`. The same file defines an example as a runnable program against a real backend, which reads credentials and configuration from the environment.